**The wait tool's removal: last step, and only when required**

The wait tool comes out of `tools` as the final step of turning async calls into ordinary calls in the Claude Messages API, and only if the error's fix says so. Every `tool_addition` or `tool_removal` block that refers to it must be deleted along with it. The change invalidates the prompt cache from the start. Earlier wait calls, together with their results, may be left in `messages`.